# How to plan Claude API training on Claude Academy

1. **Open the catalog.** Go to academy.claude.com/courses, where Claude Academy offers courses on working with AI, building with Claude, and the Model Context Protocol (MCP). Of the five groups, skip past "Start your journey", "Learn the products", "Become AI fluent" and "AI Fluency, for your world" to reach "Build with the API".

2. **Choose among the three long courses.** All three offer a completion badge.
   - "Building with the Claude API": 67 lessons, 8 quizzes, 9 hr. No other Claude Academy course lists a longer duration.
   - "Claude with Amazon Bedrock": 65 lessons, 8 quizzes, 8 hr.
   - "Claude on Google Cloud": 66 lessons, 9 quizzes, 8.5 hr.

   The last two are named for cloud providers, so match them to the provider that your team uses.

3. **Add a short course for a single topic.** "Tool use with the Messages API" has 9 lessons and is listed at 1.5 hr. "Introduction to evals" has 4 lessons and is listed at 1 hr. Each includes one quiz and a completion badge.

4. **Add up the hours.** A developer on Amazon Bedrock who takes the Bedrock course and both short courses needs 8 + 1.5 + 1 = 10.5 hr. The same plan takes 11 hr with "Claude on Google Cloud" as the long course and 11.5 hr with "Building with the Claude API". Each version covers three courses that offer a badge.